Output format specification is a Claude prompting technique in which the prompt defines precisely what the response should look like. The definition can be written as JSON, as XML or as a custom template. Its purpose is to have Claude follow every formatting element that the developer requires, which makes responses more consistent. A prompt that lists the JSON keys for a feedback analysis and a prompt that lays out an XML sales report are both instances of it.